# `its settings require a command sandbox, and none is available there`

This message appears in a Claude Code cloud session and names a Linux computer. It says that settings require a command sandbox but that no sandbox is available on that machine. The fix has two steps, both on the named Linux computer: set up the sandbox prerequisites, and then restart Claude Code there.